**A slide chart shows old numbers**

The fix for an outdated chart in Google Slides depends on its type. For an existing linked chart, click "Update" yourself once the source sheet has changed, because Claude cannot refresh it. For a chart that Claude made, request a regenerated version, since it was placed as an image with no link to Sheets. These limits belong to Claude for Google Workspace (beta), which also stops for your approval every time it would insert an image from a web address.